**Choosing between a closed set and an exclusion list**

Does a web tool need a fixed set of hosts and nothing else, or everything apart from a few hosts? A Claude Managed Agents developer (beta header `managed-agents-2026-04-01`) answers this once for searching and once for fetching, because `web_search` and `web_fetch` each have their own entry in the toolset's `configs` and their restrictions need not match. An entry takes a single list, never both kinds. For the fixed set the field is `allowed_domains`; for hosts that must stay unreachable it is `blocked_domains`.